When a customer support chatbot built on Claude takes on more complicated work, its architecture can evolve to match, but new layers are not the first thing to reach for. The questions to ask earlier are whether the existing prompts are as effective as they can be, and whether giving Claude more to call on would deliver the needed functionality. These correspond to prompt engineering and to adding tools to the prompt, where the tools can include prompt chains.